`Sign in to GitLab so` and `git gave Claude Code no sign-in for` are two ways that a sign-in message from Claude Code's `/ship` command can begin. They appear on repositories hosted on GitLab, Bitbucket, or Azure DevOps, where `/ship` opens a merge request or pull request and Claude then keeps working on it. When either one shows up, read the rest of the message and carry out any steps that it lists.